A machine learning engineer is judging how Claude Opus 5.5 handles her coding tasks, and she wants every answer to come from that one model. She has been checking the label on each response and discarding any that another model wrote.

Turning off automatic model switching removes that chore. The feature re-runs a flagged request on a less capable model, and it is enabled by default the first time a user selects Claude Opus 5.6, Opus 5.5, or Opus 5. It can be turned off anytime:

1. In Claude, go to **Settings > Capabilities** (https://claude.ai/settings/capabilities). In Claude Code, go to **Config > MODEL & OUTPUT**.
2. Toggle **Switch models when a message is flagged** off.

The safety checks still run. A request that falls back then pauses the conversation instead of switching models.